**Q: Case 57 of my Claude API eval blew up inside the scoring code. What goes in the results row, pass or fail?**

Neither. A crash in the grader, the code that scores the model's output, is logged as an error:

```
status: error
```

Marking the row as failed would blame the model for a fault in the grader, since the output was never actually assessed and may have been correct. Then fix the cause. A grader must not truncate, time out or crash even on the longest output a model might produce, so check whether case 57 was an unusually large response and make sure the grader handles outputs of that size.